An engineering director is planning what his team needs before it starts using Claude to dig into production problems, and he asks whether a New Relic account with the right permissions is enough for everything. For the New Relic connector for Claude, it is not quite enough. The connector's AI analysis tools require New Relic's Advanced Compute add-on. The marketplace listing names this under "Before you connect", next to the other prerequisites: a New Relic account, MCP access enabled in the organization's feature control manager, and a user role with MCP read permission. The add-on is tied specifically to the AI analysis tools. The director should therefore confirm that his organization has Advanced Compute if his engineers intend to use those tools.